**We're moving from the Claude API to Claude Platform on AWS. I assumed programmatic tool calling would drop to some preview tier there. Will it?**

It won't. Programmatic tool calling, the feature that lets Claude call your tools from code in a code execution container, has stable status overall and is stable on both ends of your move. Four platforms carry it as stable:

- Claude API
- Claude Platform on AWS
- Claude Models on Google Cloud (Anthropic managed)
- Microsoft Foundry (hosted on Anthropic)

The qualifiers on the last two matter, because they name the Anthropic-managed and Anthropic-hosted offerings specifically. You still need a supported model, for example claude-opus-5-6, and the code execution tool at version `code_execution_20260120` or later.